The restock skill in Anthropic's Small Business plugin names the follow-ups Claude can suggest after a run. The natural next step, once the bills arrive, is "pay the bills" (`/pay-the-bills`). Nearby options are "cash forecast" (`cash-flow-snapshot`), which shows what the committed orders do to the next 60 days, and "close the month" (`/close-month`) for when the period ends. Claude is told to offer at most three and to skip any offer the owner already declined that session.